Before a library-catalog enrichment service can send a university off to accept the charges, its server has to describe the approval in one payload, and the developer wants every key spelled correctly.

For Linked billing, in beta under Claude Platform OAuth, that payload is the JSON body of a pushed authorization request, posted to `https://auth.claude.com/v1/oauth/par`:

```json
{
  "response_type": "code",
  "client_id": "clid_01ABcDeFgHiJkLmNoPqRsTuV",
  "redirect_uri": "https://app.example.com/claude/billing/callback",
  "scope": "billing:attribution",
  "connection_type": "organization_shared",
  "connection_auth_target": "platform",
  "user_profile_id": "uprof_01HV9Z",
  "state": "YOUR_STATE",
  "code_challenge": "YOUR_CODE_CHALLENGE",
  "code_challenge_method": "S256",
  "client_assertion_type": "urn:ietf:params:oauth:client-assertion-type:jwt-bearer",
  "client_assertion": "YOUR_CLIENT_ASSERTION_JWT"
}
```

Use your own client ID and registered redirect URI. `user_profile_id` names the user profile that stands for the university. `code_challenge` is made from the PKCE code verifier that your back end stores along with `state`. The client assertion is a JWT from your identity provider for your app's **Expected audience**. Parameters can change during the beta.